**Q: For the last step of my agent loop I'd like a different `tool_choice` than on earlier turns. The loop runs on a message thread. Can I just flip it on that one request?**

That continue request would be rejected. In a Messages API message thread (the beta that stores the conversation server-side so you send only new messages), `tool_choice` is a fixed field, as are `model` and `thinking`, among others. Altering one midway returns a 400 `thread_fingerprint_mismatch` error, which names the fields that differ, so you can see what changed.

The way to switch is a new thread. Send the whole conversation from your own copy, with `system`, `tools`, the new `tool_choice` and `"thread": {"type": "create"}`. Any further turns continue from that response's `id` and repeat the new value.